After signing in, Chloe's test script received two tokens from the login service. She pasted the wrong one into a request, and her lesson-planning server let it through.

The one she pasted was an ID token. An OAuth-protected MCP server should accept only access tokens and never an ID token.

If Chloe's authorization server follows RFC 9068, she should check the token's `typ` header and accept only `at+jwt` or `application/at+jwt`. This check depends on that condition. The example servers in the MCP authorization guide don't check `typ`, because many authorization servers use another value there. Since Chloe started from one of those examples, she has to find out whether her authorization server follows RFC 9068 and, if it does, add the check herself.